**Q: Is it fine to break out of a Claude message thread stream once I've seen all the text I expect? Saves a few events.**

Read it through instead. The SDK helper for message threads, a Claude API beta, records the response when the stream reaches the `message_stop` event. If you do leave early, end the stream so that the thread is free for the next turn. The streaming method is `thread.stream(...)` in Python, TypeScript, and Ruby, `thread.SendStreaming(...)` in C#, `thread.SendStreaming(ctx, params)` in Go, `thread.sendStreaming(...)` in Java, and `$thread->sendStream(...)` in PHP. C# has one timing quirk: the request isn't sent until your code starts reading the stream.